**Keeping rent from shrinking in Claude's budget scenarios**

*Most of our operations line is a lease we can't get out of. If I ask Claude to chart losing some funding, how do I stop it from trimming ops like everything else?*

Say so in the prompt. When you ask Claude in a Claude app chat to draw budget scenarios side by side, name any categories you know are fixed costs. A short note such as "ops is mostly rent" is enough. Claude then holds that line steady across the scenarios it draws. Put it alongside your total and percentage split in the same message, so the fixed category is accounted for in each of the stacked bars.